To turn free-text apartment listings into tidy records, a rental search site compels Claude Fable 5 to call a tool on each request. On Claude Fable 5.2 the same requests get a 400 error, because `tool_choice` values `{type: "any"}` and `{type: "tool", ...}` are rejected.

There are two replacements. The site can use `{type: "auto"}`, name the tool in an explicit instruction, and set `strict: true` on the tool so the call matches its schema, which is strict tool use. If the tool existed only to obtain schema-valid JSON, JSON outputs are the better fit.

One exception matters. In an organization with customer-managed encryption keys, Claude Fable 5.2 offers neither strict tool use nor JSON outputs. Such an organization keeps `{type: "auto"}` and the instruction, leaves out `strict`, and validates the tool input in its own code.